No major literature search is scheduled for the roughly 2 days that the Bio-Research plugin's problem selection workflow spends on a project's branch points; the exception is when particular decision points call for technical information. The time goes into mapping the decision tree, finding its major branches, giving each decision its criteria, establishing a Level 1 / Level 2 rhythm and writing protocols for getting unstuck. A 1-2 page Decision Tree Map records the result. In Anthropic's scientific-problem-selection skill this is Skill 5, Decision Tree Planning, Phase 6 of the Skill 9 Meta-Framework.